**I asked Claude to run `claude mcp add --web` for me and it quit immediately. Is it broken? I thought it always waits.**

Nothing is broken. This Claude Code command (v2.1.330+ on Pro, Max, or Ultra; v2.1.332+ on Team or Enterprise), which adds an MCP server to your claude.ai account as a connector, skips the wait in two normal cases.

Yours is one of them: when Claude runs it for you, when its input or output is piped, or in a cloud session, it prints the link and what to click, then exits. Finish on claude.ai, then load the connector's tools.

In the other case it reports `already connected` or `needs no sign-in from you`. No browser opens, and loading the tools is all that remains: run `/reload-plugins` or start a new session, then check `/mcp`.